The Claude Team plan introduced administrative tools for controlling user management and billing management. Anthropic listed the feature as "Admin tools and billing management" in its May 1, 2024 announcement of the plan. The company said the tools offer a convenient way to handle users and billing, with easier onboarding and less overhead as the stated benefits for teams that use Claude in a shared workspace.